`mcp_tool_use` is the block type produced by the MCP connector on the Claude API. In a turn where Claude also calls a client tool (a tool that the developer's code runs), it follows the same pattern as `server_tool_use`, the block for Anthropic-run tools: it can arrive without a result block. The API adds no other marker, so a missing matching result is the sign that the MCP call is not complete.